**Q: I'm writing a thin HTTP wrapper around file downloads in the Claude API. Apart from authentication, which Anthropic-specific headers should my wrapper be able to send?**

Plan for three. The Download File endpoint of the beta Files API, `GET /v1/files/{file_id}/content`, accepts these headers, and all of them are marked optional:

- `anthropic-version`, a string
- `anthropic-beta`, an array of AnthropicBeta values
- `anthropic-workspace-id`, a string

Note the type difference: `anthropic-beta` is an array, while the other two are plain strings. A typical request to api.anthropic.com sends `anthropic-version: 2026-10-21` along with the bearer token. The example request for Claude Platform on AWS also sets `anthropic-workspace-id`.